A Go loop that reads Claude Managed Agents session events should finish once the session reports that it has terminated. Idle events call for a look at the stop reason before leaving, whereas termination is an exit signal on its own. The Go SDK's beta API delivers that status as `anthropic.BetaManagedAgentsSessionStatusTerminatedEvent`.

```go
events:
for stream.Next() {
    current := stream.Current()
    switch event := current.AsAny().(type) {
    case anthropic.BetaManagedAgentsSessionStatusIdleEvent:
        if event.StopReason.Type != "requires_action" {
            break events
        }
    case anthropic.BetaManagedAgentsSessionStatusTerminatedEvent:
        break events
    }
}
```